A bootcamp graduate has partial text fragments and finished events arriving on one connection and wonders where to see code that turns them into readable chat bubbles. Anthropic's road trip planner quickstart, a Next.js chat on Claude Managed Agents, splits that work across two files.

In `src/lib/use-managed-agent-session.ts`, the SDK helper `accumulateManagedAgentsEvent` folds streaming previews in the browser. Previews are the early fragments requested with `event_deltas`, such as the reply arriving token by token. The same file appends buffered events as they arrive.

In `src/lib/transcript.ts`, the session's event log is folded into renderable turns. That file also folds thread events, the ones produced when the planner agent exchanges messages with its reviewer agent, into the rail and the chat.